**Flexibility of component display in the email agent demo**

Flexibility, in the UI State and Components Specification for the email agent demo in `anthropics/claude-agent-sdk-demos`, refers to how custom components are displayed. A component is a React view that renders UI state, the agent's persistent, structured data. The design allows three presentations for a component: inline, as a panel, or as a modal. Charts, tables and timelines are examples of the components that the architecture has in mind.